**Q: I've written plenty of Python services, and I skip argument checks on internal helpers. Since only Claude will be calling my tool on Vertex AI, can I skip them here too?**

Keep the checks. For a tool function, meaning a Python function that Claude calls when it needs extra information, the guideline is to always check that required parameters are present and valid. Put the check ahead of the function's real work, as this date/time tool does:

```python
from datetime import datetime

def get_current_datetime(date_format="%Y-%m-%d %H:%M:%S"):
    if not date_format:
        raise ValueError("date_format cannot be empty")
    return datetime.now().strftime(date_format)
```

An empty `date_format` is rejected before any formatting happens. The check also produces a specific error message, which Claude sees and might use to call the function again with corrected parameters.